Kustomize and `kubectl apply` are the two ways to deploy a Claude Enterprise MCP tunnel stack from rendered manifests, with no Helm install and no Argo CD. Both need the "Your own server certificate" option, in which you create a dedicated certificate authority and issue and renew the proxy's certificate. With `kubectl`, apply `rendered.yaml` (the output of `helm template`) and check the rollout:

```bash
kubectl apply -f rendered.yaml
kubectl -n mcp-tunnel rollout status deployment/mcp-tunnel
```

After Kustomize, run the same rollout command.